Lena edits a monthly newsletter for a gardening club and always wants to see a test copy before members receive it. This month she also needs it to go out on a set morning while she is away.

The `manage-poptin-email-campaigns` skill in the Poptin plugin for Claude covers her whole sequence. It creates, edits and designs Poptin email campaigns, reviews launch readiness, sends approved tests, and sends or schedules campaigns with confirmation. It also manages campaigns that already exist.

Lena can have the newsletter drafted and designed, ask for a launch-readiness review, approve a test send, and then confirm a schedule for the chosen morning. Tests need her approval, and the final send or schedule needs her confirmation. The skill is meant for campaign work, not popup design, so a redesigned signup popup is outside its scope.